**Q: My Ruby code reads `name` from RBAC roles and treats the analytics and spend limit methods as not yet GA. Is that still the right approach with the Anthropic Ruby SDK?**

Both habits are out of date. Version 1.77.0 of the Anthropic Ruby SDK (2026-10-07) added `display_name` to RBAC (role-based access control) roles and deprecated `name`, so read `display_name` instead.

Version 2.4.0 (2026-11-02) added generally available methods for analytics, spend limits and RBAC. The same release added `user_profile_id` to External Keys and to Workspaces. The `display_name` switch works from 1.77.0 onward, while the GA methods require 2.4.0 or later.